**Long conversations get condensed too early**

A research analyst working through many lengthy reports notices that Claude Desktop condenses her conversation near 200K tokens. Her company runs Claude Desktop on third-party (3P), and its deployment accepts 1M-token requests for the model she uses.

What she sees is compaction. A session compacts a long conversation to stay within the context window that it assumes for the model, even when the provider accepts more. Her administrator can declare the larger window on the model's entry in `inferenceModels`, the list of models that the picker offers. A gateway routing alias for a Claude model with a native 1M window, such as Claude Sonnet 5, needs `behavesAs` set to that model's ID. Any other model served with a 1M window needs `supports1m` and `prefer1m`. The declaration belongs only on a model that accepts the larger requests, because otherwise requests past its real limit fail at the provider.